**Q: Lots of people have Viewer on the Google Cloud project where I'd put our EFS bucket. The data's sealed, so that's harmless, isn't it?**

Some of it isn't sealed. In customer-owned storage for Enterprise Frontier Safeguards (EFS, in beta), the bucket can also hold Transcripts and Safety Case files, and whoever downloads those can read them. A person with the Viewer role on the project can download objects from every bucket in it, those files included.

The Editor and Owner roles go further: they can also change or delete the objects. This access spans the whole project, so share one project among several Anthropic organizations only if you accept it.